**Checking that a toolpath cuts the right place**

No machining time is taken from an operation that fails its geometry check in the Claude for Manufacturing plugin; it gets fixed or dropped. The check compares generated toolpath points with intent: a bore's points within the hole radius, a pocket's inside the pocket boundary, a profile's outside the boss. Each operation's record holds the points read, the count meeting the intent, and a pass or fail. The plugin's CAD adapter reference adds this step because a path has cut the wrong region of a part while Fusion's `isToolpathValid` reported it valid.